`cache_read_input_tokens`, the count of tokens served from Claude's prompt cache on a request, is spelled differently across the Claude SDKs. Python, TypeScript, Ruby and Rust keep the snake_case name, while PHP, Go, C# and Java use their own casing, and Java exposes it through method calls.

| SDK language | Access |
|---|---|
| Python, TypeScript, Ruby, Rust | `response.usage.cache_read_input_tokens` |
| PHP | `$message->usage->cacheReadInputTokens` |
| Go, C# | `resp.Usage.CacheReadInputTokens` |
| Java | `.usage().cacheReadInputTokens()` |